**Which API do I call if I want Enterprise Frontier Safeguards on my customers' Claude traffic?**

Use the Messages API. Enterprise Frontier Safeguards (EFS) for customer traffic is the beta arrangement in which a company that serves Claude to its own customers lets eligible ones use supported models, with safety data stored in a bucket that the company or the customer holds. The Messages API is the sole API listed as supported on each platform: the Claude API, Claude Models on Google Cloud (Anthropic managed), Amazon Bedrock (bedrock-runtime), Claude Platform on AWS, and Claude Models on Google Cloud (Google managed). The model list changes from one platform to another, but the API stays the same, and its status is Beta everywhere.